"This widget isn't available for this account" means that your plan doesn't include widgets. The notice shows on Claude-made home screen widgets in Claude for Android, which are in beta on the Pro, Max, and Ultra plans. If the widget has a scheduled task, which Claude sets up for content such as a morning digest, delete that task under Scheduled. Each run of such a task counts toward your usage limits.